**Design note: what a Claude connector verifies when it receives a file**

This note covers a remote MCP server, added from Claude's Connectors Directory and serving revision 2026-07-28, that takes uploads through the experimental `io.modelcontextprotocol/files` extension. Claude calls an upload tool once with a description of the file and again after the bytes have been delivered. The file argument, marked in the schema with `x-mcp-file`, holds that description, and the server treats all of its fields as unverified.

**Schema limits aren't enough.** `maxSize` lets Claude refuse an oversized file ahead of the call, and `accept` is a hint. We write the limits into the argument's `description` too, and test size and type ourselves.

**Every call.** Our own code validates the arguments, using a validator that accepts `x-mcp-file`.

**First call.** No bytes are present, only details such as `id`, `name`, `mimeType`, `size` and `digest`. We check the user's write access to the destination, the quota, the type and the size. If the file is acceptable, we return an upload request (a result that asks Claude to send the file) and don't run the tool.

The type check is lenient at this stage. Claude derives `mimeType` from the file's name or from its first bytes, and falls back to `application/octet-stream` for a type it doesn't know. We allow that value on the first call. A tool that takes text files, JSON for example, also allows `text/plain`.

**Second call.** We inspect the bytes to establish the real type. We also verify `digest`, defined as the SHA-256 of the bytes in unpadded base64url, before anything relies on it.

**No questions.** Tools that move files don't return input requests, meaning questions to the user.